**Where a tool result goes when a script made the call**

A tool result in the Claude API does not always land in Claude's context. When the call comes from a script that Claude wrote for the code execution container, the container pauses while the tool executes, and the running code receives the result. Ordinary control flow in the script then processes it, and Claude sees nothing but what the script outputs at the end. That routing of results to code is how programmatic tool calling operates.